`cma-server-admin`, the admin command-line tool in self-hosted Claude Managed Agents, creates environments and the environment keys that belong to them. An environment key is the credential held by workers that poll the server, and it authenticates one environment's work queue and sessions. The tool runs on Linux, for x86-64 and Arm, and on macOS with Apple silicon.